**Choosing the location Claude Code calls on Google Cloud**

Diego writes the rollout script for an engineering group whose Google Cloud quota was allocated in `us-east5`. A sister team prefers a Europe-wide location, and a third wants no particular region at all. He wonders whether he needs three different configuration methods.

One environment variable covers them. On Google Cloud's Agent Platform, formerly Vertex AI, Claude Code supports global, multi-region, and regional endpoints, and `CLOUD_ML_REGION` selects among them:

```bash
export CLOUD_ML_REGION=us-east5   # a specific region
export CLOUD_ML_REGION=eu         # a multi-region location (us is another)
export CLOUD_ML_REGION=global     # the global endpoint
```

Each team's script uses one of these lines. Model availability differs across regions, multi-region locations, and global endpoints, so Diego should confirm that each team's models are supported in its location.